**Q: My friend asks Claude on Android "What restaurants are near me?" and gets local suggestions. I'm on my company's Team plan and can't get that. Why?**

Your plan is the reason. Members of Team or Enterprise plans can't access the location tool in Claude on Android at this time.

On other plans, the location tool lets Claude use the device's location to suggest nearby places and services. When someone asks a question like your friend's, or "Find nearby parks for jogging," Claude requests location access if it hasn't already been granted and then gives suggestions relevant to where the person is. Those places can be viewed on a map, with navigation directions available.